A university's phone administrator needs to make two account-level changes: one to the general phone settings and one to a particular policy. He wonders whether the same request handles both.

The Zoom Phone API keeps them on different paths within its Settings tag. According to the Phone reference in the partner-built Zoom plugin (anthropics/knowledge-work-plugins), each has a GET for reading and a PATCH for updating:

```
GET   /phone/settings                phoneSetting
PATCH /phone/settings                updatePhoneSettings
GET   /phone/policies/{policyType}   GetAccountPolicyDetails
PATCH /phone/policies/{policyType}   updateAccountPolicy
```

Phone account settings live at `/phone/settings`, which takes no path parameter. Account policies are handled per policy type, so `policyType` appears in the path. He can read the settings with `phoneSetting` and change them with `updatePhoneSettings`, then read the policy with `GetAccountPolicyDetails` and change it with `updateAccountPolicy`.